**Q: A coworker told me every recent Claude model gets 1M context automatically in Claude Code on Agent Platform. We're pinned to Sonnet 4.6, so we're covered, right?**

Not automatically. In Claude Code on Google Cloud's Agent Platform (formerly Vertex AI), Sonnet 4.6 and Opus 4.6 reach the 1M token context window only when you select their `[1m]` variant. The default 1M window applies to Fable models, Sonnet 5 and later, Haiku 5.5, and Opus 4.7 and later.

You can select the variant in two ways. The setup wizard offers a 1M context option when it pins either 4.6 model. For a manually pinned model, append `[1m]` to the model ID:

```bash
export ANTHROPIC_DEFAULT_SONNET_MODEL='claude-sonnet-4-6[1m]'
```